Minutes before doors open, a concert venue's seating agent begins releasing held seats, and the on-call developer wants it cut off from the box office MCP server. The agent runs on self-hosted Claude Managed Agents and identifies itself with agent tokens, short-lived JWTs that the server signs in its name.

She has two ways to stop the server from sending more of them: remove that MCP server entry from the agent, or archive the agent.

Neither action cancels a token that has already gone out. Such a token remains valid until the time in its `exp` claim, which is at most 5 minutes by default. During that window, whoever holds the token can act as the seating agent at the token's audience, the receiver it was issued for. She keeps watching the box office logs until those last tokens expire.